`zoom-docs-mcp` is a bundled server in the Zoom plugin for Claude, hosted at `mcp.zoom.us` and purpose-built for Zoom Docs creation and retrieval. It is separate from the main Zoom MCP (Model Context Protocol) server at `mcp-us.zoom.us`. The plugin's `zoom-mcp` skill directs Docs-specific MCP work to this dedicated server and away from the main one.